# Troubleshooting: Unexpected Results from `GET /v1/environments/{environment_id}/work/stats`

This entry covers Get Queue Statistics, the Claude API's beta endpoint for an environment's work queue, which Anthropic's examples call with `anthropic-beta: managed-agents-2026-04-01`. Successful calls return a `BetaSelfHostedWorkQueueStats` object.

## `workers_polling` does not match the workers you are running

The field counts workers that have polled for work during the last 30 seconds. It is not a count of every worker you started. Check two things. First, confirm that your workers include `worker_id` in their poll requests, since the field requires it. Second, confirm that they polled within the 30-second window, because a worker whose last poll is older falls outside the count. The field's type is a number or null, so a dashboard should accept both.

## `oldest_queued_at` is null

A null value means that the work stream is empty. When the stream holds anything, the field carries an RFC 3339 timestamp for its oldest item.

## `oldest_queued_at` is set although nothing is waiting

The timestamp considers pending items as well as queued ones. An item that has been polled and not acknowledged still belongs to the stream and can be the oldest one in it.

## The call fails with HTTP 400

Read `error.details.error_code` in the response body. Two codes are listed for this endpoint, both with status 400: `claude_code_key_creator_not_member` and `organization_on_hold`. The status alone cannot tell them apart. The endpoint can also return the general HTTP errors that apply to any method of the API, so a failure will not always carry one of these two codes.